Two folders sit on a shared drive at a board-game publisher, one from spring and one from autumn, each holding a `ca.crt`. The company's Claude Enterprise MCP tunnel (release 3.0.0 or later) uses its own server certificate, and a developer grabs the autumn file because it's the latest.

Recency is the wrong test. The file to fingerprint is the `ca.crt` of the certificate authority (CA) that signed the `tls.crt` deployed on that install, and it might not be the newest CA. If the spring CA signed the deployed certificate, she runs this from the spring folder:

```bash
openssl x509 -in ca.crt -noout -fingerprint -sha256 | cut -d= -f2 | tr -d : | tr A-F a-f
```

Fingerprinting the autumn file could make the spring CA look unused under **Certificates**. Revoking it would make requests fail immediately until an Owner adds it again or she replaces it.